**State that survives a module reload but not `/clear`**

A pane drawn by a Claude Code mod may depend on a value that should persist when the module reloads, yet isn't needed beyond the current session. The storage with that lifetime is `$.state`. Four events end a value kept there: the session ending, and the user running `/clear`, `/resume`, or `/branch`. A reload of the module isn't among them, so editing the mod's code during development leaves the value in place.